openpyxl, xlsxwriter, pypdf, pdfplumber, python-docx, python-pptx and pillow make up the file-processing group of Python libraries in the Claude API's code execution tool. They are pre-installed in the tool's sandboxed container, so code that Claude writes can use them with no installation step. Their presence matters because the container lacks internet access and cannot install other packages at runtime.